**Why one scan override event can name two different scans**

A record of a plugin security scan allowance in Claude's Compliance API can show two scan identifiers that don't match. This happens in two cases: the scan an administrator allowed has been replaced by a newer completed scan, or that allowed scan isn't on record anymore. The identifier at the top level of the event belongs to the scan the decision covers, while the nested one belongs to the snapshot of the scan in effect for the plugin version at that moment. These fields are `scan_id` and `scan.scan_id` on the `claude_plugin_security_scan_override_updated` activity, listed by `GET /v1/compliance/activities`.